# Questions and Answers: When Should a Rust Managed Agents Loop Stop?

These answers cover reading the event stream of a Claude Managed Agents session with the Rust SDK's beta methods, where streamed events have the type `BetaManagedAgentsStreamSessionEvents`.

**Which events end the loop?**
`SessionStatusTerminated` always does. `SessionStatusIdle` does so conditionally: break when `idle.stop_reason.kind()` returns anything other than `"requires_action"`, and keep reading when it returns that value.

**Is a `SessionError` event grounds for leaving?**
No. Print or log `event.error` and read the next event. A session that gives up follows the error with an idle or terminated event, and those decide the exit.

**How can I tell that the session stopped early?**
Inspect `stop_details` on the idle event. The field is optional; when present it describes an early stop, a refusal being one example, and `details.kind()` gives the kind.

**Does a denied custom tool call need a reply or an exit?**
Neither. Custom tools are the ones your program executes, and their calls arrive as `AgentCustomToolUse`. When `evaluated_permission` is `Deny`, the server answers the call.

**What if the permission is absent or unfamiliar?**
Leave the tool unexecuted. The client can return an error, and the session stays open. These arms end the match on `&call.evaluated_permission`, after the `Allow` and `Ask` arms, with `Permission` aliasing `BetaManagedAgentsAgentEvaluatedPermission`:

```rust
Some(Permission::Deny) => {}
other => {
    let problem = format!("Not running {}: its permission is {other:?}", call.id);
    return Err(anthropic::Error::other(problem));
}
```